**Why do my later effort reductions on Claude look so much less convincing than the first one?**

That pattern is expected. Savings from lowering Claude's effort level saturate step by step: each reduction saves less than the previous one, while the variance of eval results grows. The gain shrinks just as it becomes harder to measure. An eval-driven cost-reduction search therefore stops cutting effort inside the noise band, the range over which your eval's results vary between repeated runs. Judge each cut on aggregate non-inferiority (overall quality no worse) over multiple runs, not on single cases. The shape comes from representative benchmark evals, so measure it on your own eval, and re-check prompt cache health after every effort change so that cost figures stay accurate.